**The active profile (`ConfigDir::active_profile`) in the Anthropic Rust SDK**

The active profile, exposed as `credentials::profiles::ConfigDir::active_profile`, is the third and final step of the Anthropic Rust SDK's credential search. The builder's `build` method runs that search when neither `ANTHROPIC_API_KEY` nor `ANTHROPIC_AUTH_TOKEN` is set, and it uses the first credential it finds. The active profile is therefore reached only when the two earlier steps, a profile named by `ANTHROPIC_PROFILE` and a workload identity from environment variables, supplied nothing. `ant auth login` saves a login for this profile by default.